**Q: Does an MCP server have to remember which protocol version and features a client told it about earlier in the conversation?**

No. In specification version `2026-07-28`, the Model Context Protocol (MCP) is stateless, so each request is self-contained. The client attaches two things to every request it sends: the protocol version and its capabilities, meaning the features it supports, such as handling elicitation (asking the user for input).

Both travel in the request's `_meta` data. A server can therefore look at the request in front of it and find the version and client capabilities there, on the first request and on the hundredth alike. If you are writing a client, include this information each time rather than sending it once.